**Capture volume for a preserved-thinking migration**

Capture volume, the number of conversations recorded as raw Claude API request bodies, can stay modest: ten to thirty normal conversations suffice. A preserved-thinking migration looks for edits to earlier turns that invalidate `thinking` blocks on models including Claude Fable 5.2, Opus 5.5+ and Sonnet 5.5+. The recordings do two jobs. They are first diffed to spot likely edits, and afterwards they are replayed as the test slice that draws out the API's own diagnosis.